Compaction isn't an option for a stamp dealer's inventory agent, so it removes old screen captures. It runs Claude's computer use tool on a model with preserved thinking, where that removal invalidates later thinking blocks, and the developer would like the Claude API to discard them.

That takes the `thinking-binding-controls-2026-08-01` beta header plus these settings, sent on the first pruned request and on every request after it:

```json
{
  "thinking": {
    "type": "adaptive",
    "block_binding": {
      "prefix_mismatch_behavior": "drop_block"
    }
  }
}
```

`"drop_block"` doesn't work when `thinking.type` is `"disabled"` or `"between_tools"`. An agent using either value, on a model that accepts it, does the cleanup itself by removing every `thinking` and `redacted_thinking` block that follows the earliest pruned screenshot. Claude continues without the dropped reasoning, which can cost more output tokens.